**Code review: a chart request to Claude Opus 5.5 headed for production**

A teammate adapted the Python code from the Claude Cookbook recipe "Using Haiku as a sub-agent" (published March 13, 2024) for a production service. Here `extracted_info` is the merged output of Claude Haiku 5.5 sub-agents, the calls that read the PDFs, and `extract_code_and_response` is the recipe's helper that looks for `<code>` and `</code>` and returns the code and the prose separately.

```python
prompt = f"Answer the question: {QUESTION}\n\nAlso generate matplotlib code.\n\nExtracted Information:\n{extracted_info}"
messages = [{"role": "user", "content": [{"type": "text", "text": prompt}]}]
response = client.messages.create(model="claude-opus-5-5", max_tokens=4096, messages=messages)
generated_response = "".join(block.text for block in response.content if block.type == "text")
matplotlib_code, non_code_response = extract_code_and_response(generated_response)
if matplotlib_code:
    exec(matplotlib_code)
```

**Message shape: approved.** One user message with one text block matches the recipe, and the block contains the question, the code request and the extracts under "Extracted Information:".

**Reading the response: approved.** The join takes `block.text` only from blocks of type `"text"`, exactly as the recipe does.

**Prompt wording: change requested.** A single prompt can ask for both the answer and the plotting code, but this version dropped the recipe's instruction "Enclose the code within `<code>` tags." The helper depends on those tags to separate code from prose. When it doesn't find both, it returns `None` for the code and nothing is plotted. Please restore the sentence.

**`exec`: blocking.** The recipe calls `exec` on model-written code for demonstration purposes only, and it warns that doing so outside a sandbox is not good practice. Production code must execute the generated matplotlib code in a sandboxed environment.